# How to move an MCP extension from Beta to Stable

In the Model Context Protocol (MCP), SEP-3392 (Extension Lifecycle, a Final Process SEP created 2026-09-25) describes a Stable extension as a released and maintained part of the ecosystem that lives outside the core specification. A SEP is the proposal that MCP maintainers review to make such a change. These steps take a Beta extension to Stable.

1. **Choose the submitter.** An Extension Maintainer (a person listed in the extension repository's `MAINTAINERS.md`) or the Working Group submits the proposal.
2. **Write a second Extensions Track SEP.** The first one admitted the extension to Beta. This one goes through the same review and acceptance process as a Standards Track SEP.
3. **Link the history.** The SEP MUST link the Beta SEP and the location of the extension.
4. **Prove real use.** It MUST do so through the known-implementations list.
5. **Show interoperation.** Two independent implementations MUST work together, with at least one on the client side and one on the server side.
6. **Attach a conformance scenario.** It MUST meet what SEP-2484 requires of a Standards Track SEP. Only an extension with no observable protocol behavior is exempt.
7. **Move and publish.** After the SEP reaches Final, the specification moves to `specification/stable/<name>`, and the Extension Maintainers publish the first Stable revision.

Leave the extension's identifier alone throughout. It was fixed when the extension was created, and a stage change does not alter it. Check, too, that the specification says which core protocol revisions each of its own revisions applies to, because that statement is mandatory.

Two exits lead out of Stable: promotion to Core and deprecation.